# Supplying conversation history to a Claude batch request

To continue a conversation in the Claude Message Batches API, a request lists the earlier turns in order, and every turn needs a `role` and `content`. Alternating `user` and `assistant` turns match how Claude models are trained. If two `user` turns or two `assistant` turns appear back to back, they are merged into a single turn. The list is capped at 100,000 entries per request and goes in the `messages` field of `params`.

```json
[
  {"role": "user", "content": "Hello there."},
  {"role": "assistant", "content": "Hi, I'm Claude. How can I help you?"},
  {"role": "user", "content": "Can you explain LLMs in plain English?"}
]
```